A consultancy builds Claude-powered support bots for many clients, and each client insists on viewing request timing in the monitoring tool it already uses. The developers want a checklist for kickoff calls.

OpenTelemetry tracing from the Claude API and the Anthropic SDK suits this, because OpenTelemetry is a vendor-neutral standard. A trace records one request from start to finish. Anthropic lists 19 partner platforms for these traces: Amazon CloudWatch Omni, Arize AI, Braintrust, Databricks, Datadog, Dynatrace, Elastic, Grafana Cloud, Honeycomb, Langfuse, LangSmith, Mixpanel, New Relic, PostHog, Pydantic Logfire, Raindrop, Sentry, Snowflake, and Splunk.

When a client names something else, the test is whether it accepts the OpenTelemetry Protocol (OTLP), since any such platform works. Setup means registering a tracer provider for SDK tracing, adding a destination in the Claude Console or Admin API for API tracing (Admin permission required), or doing both.